**Does the differentiation skill ban color on worksheets? I assumed so, since everything ends up on the copier.**

No, color is allowed. The accessibility rule in the output contract of `k12-lesson-differentiation`, a skill in Anthropic's `anthropics/k12-teacher-skills` repository, does start from the assumption that the pages get photocopied. What it requires is that meaning live in the words, never in color, position or decoration alone. In its phrasing, "color is welcome, just never the only carrier of meaning." A worksheet can therefore use color, provided that the text also states whatever the color is meant to convey, so the page still makes sense after it has been copied.